**Q: Deleted the worktree folder by accident. Is the Claude Code session that lived in it dead?**

You can still resume it. If the worktree directory no longer exists, Claude Code resumes the session in the directory you launched Claude from. It tells you the worktree is gone and clears the session's worktree binding, which is the link between that session and its worktree.

Pay attention to where you launch from, because that is where the session ends up. Running the resume from your main checkout, for example, puts the session in the main checkout:

```bash
claude --resume <session-id>
```